# Troubleshooting: null fields and mismatched hashes in Claude Compliance API file metadata

These entries cover responses from `GET /v1/compliance/apps/chats/files/{claude_file_id}`, the Get file metadata endpoint.

**The `md5` field differs from the `Content-MD5` header of the download.**
The two values have different origins and different encodings. `md5` is a lowercase hex MD5 of the file's preferred downloadable variant, recorded at upload time. `Content-MD5` is set by the sibling `/content` endpoint, is base64 per RFC 1864, and is computed over the exact bytes served. Convert both to one encoding before comparing them. If they still disagree, the header is authoritative.

**`md5` is null.**
No stored hash is available for that file. The `Content-MD5` header on a `/content` download is a separate value computed from the served bytes.

**`mime_type` is null.**
This field normally holds the MIME type of the preferred downloadable variant, for example `application/pdf`. It may be null for files that have no downloadable content, and code-interpreter outputs are one such case.

**`size_bytes` is null.**
The size in bytes of the preferred downloadable variant is reported only if it is known, and null means that it is not.

**`purview_sensitivity_labels` is null.**
This field reports Microsoft Purview sensitivity labels, and null means that no answer is available. One cause is that Anthropic had not enabled the field for the organization when the file was uploaded. For a project file the field is always null. A null here does not say that the file was unlabeled.